A Common Expression Language (CEL) `condition` is the option for SPIFFE ID patterns too complex for `subject_prefix` in an Anthropic federation rule for the Claude API. Simpler cases need no CEL: `subject_prefix` compares the JWT-SVID token's `sub` claim as opaque text, by exact value or trailing-`*` prefix. Beside it, `audience` checks the `aud` claim against the value spiffe-helper was configured to request.

```json
"match": {
  "subject_prefix": "spiffe://prod.example.com/ns/inference/sa/worker",
  "audience": "https://api.anthropic.com"
}
```